A token stored in an environment variable is not shielded from Claude Code's sandboxed commands by default, because the list of protected variables starts out unset. To change that, list each variable as an object with two required parts: the variable's `name` and a `mode`. The mode `"deny"` or the mode `"mask"` decides how the variable is protected, and masked entries accept extra optional fields. These objects go in an array under the settings key `sandbox.credentials.envVars`.